A data team compares two Claude models for generating SQL from plain-language questions. They send identical requests to `claude-fable-5-2` and `claude-opus-5-6`, leave every optional setting alone, and assume the test is level.

One setting differs without their touching it. The effort parameter, which steers how much a model thinks under adaptive thinking, has a per-model default on the Claude API:

| Model | Default effort |
| :-- | :-- |
| Claude Fable 5.2 | `high` |
| Claude Opus 5.6 | `medium` |
| Claude Sonnet 5.6 | `medium` |
| Claude Haiku 5.5 | `medium` |

Their run therefore compared Claude Fable 5.2 at `high` with Claude Opus 5.6 at `medium`. Any level other than the default must be set explicitly. The team should rerun Claude Opus 5.6 with effort set to `high` before concluding that it falls short and moving to Claude Fable 5.2.